**Q: I use Claude Code both in the terminal and in the desktop app. Do I have to rely on computer use to test iOS apps in both?**

Only in the terminal. From the Claude Code CLI, computer use is how Claude reaches the iOS Simulator. In Claude Code Desktop, computer use has a different role: it provides screen control for apps that don't have a dedicated pane. The iOS Simulator does have one, the iOS Simulator pane, which is in public beta on macOS for Pro, Max, Ultra, Team, and Enterprise plans, except with a third-party provider or in Enterprise organizations with a HIPAA configuration enabled. With that pane, Claude controls the simulator directly, so you don't need computer use and can keep using your screen.